Each extra filter in a search for look-alike customers shrinks the result set geometrically, so five criteria usually suffice while eight find nobody. Criteria also have to be something the owner can act on, which rules out a description like "companies with strong internal culture". Both limits, the maximum of five criteria and the exclusion of non-actionable traits, are set by the Ideal Customer Profile guide of the lead-finder skill in Anthropic's Small Business plugin.